Two JSON documents can mean the same thing and still differ byte for byte, and the signature on a Claude Managed Agents webhook depends on the bytes. If a web framework parses the body and writes it out again, as happens with Express `.json()` or Flask `.get_json()`, verification fails on a legitimate delivery. The fix is to hand the untouched body to `client.beta.webhooks.unwrap()` (beta), which in Python with Flask means `request.get_data(as_text=True)`.